**Reading signals in the message stream**

A host built on the Claude Agent SDK for TypeScript learns about a session from the messages that it receives. Several releases added signals for things that went wrong, were dropped or were postponed.

The first message to inspect is `system/init`, typed as `SDKSystemMessage`. Version 0.3.283 added `plugin_errors` to that type, including a `path` that identifies a `--plugin-dir` entry that did not load. The same version stopped discarding warnings and notices raised during a turn: stream-json output began carrying them as `system/informational` messages.

Tool results can also be partial in ways that are flagged. Under version 0.3.287, an MCP tool's `tool_use_result` omits `structuredContent` when it exceeds 1,048,576 JSON characters and sets `structuredContentOmitted: true`. Tools from SDK servers and MCP Apps tools were excepted from that limit, although 0.3.295 later gave MCP Apps tools a cap of 8,388,608 JSON characters.

A second flag marks delay instead of loss. Since 0.3.286, a person's priority `now` message joins the running turn without stopping it and sends running shell commands, agents and MCP calls to the background. When a WebFetch or WebSearch call steps aside for such a message, version 0.3.287 and later report `{ detachedToolCall: true }` as its `tool_use_result`, and the result arrives in a later turn.

Waiting is signalled too. With unattended retry (`CLAUDE_CODE_RETRY_WATCHDOG`), version 0.3.280 began emitting `rate_limit_event` (`rejected`, `resetsAt`) as a usage-limit wait starts, and `api_retry` heartbeats continue while sub-agent work waits.